Some familiar parts of the `ant` CLI don't carry over to Claude Platform on AWS, which `ant` supports from 1.42.0. The OAuth sign-in `ant auth login` has no role there, and the AWS settings are not read by `ant beta:worker`. Changing `ANTHROPIC_BASE_URL` or passing `--base-url` has no effect on the gateway address either. To send requests to a different gateway URL, set `ANTHROPIC_AWS_BASE_URL` or pass `--aws-base-url`.